**Was editing CI config part of the plan for the Claude Code GitHub Action?**

Yes. "Ability to modify workflow files" was one of eight items under "Path to 1.0" in the Claude Code GitHub Action roadmap, which Anthropic wrote for the action's beta and keeps in the anthropics/claude-code-action repository. The plan was to let Claude update GitHub Actions workflows and other CI (continuous integration) configuration files, so its scope went beyond workflow definitions alone. It is a separate item from the one about seeing CI results: that one concerned reading failures and fixing pull requests and is struck through, while the workflow-file item is not struck through.